# Worked example: taking `feature-1` from failing to handed off

Suppose a project uses the example `CLAUDE.md` from Anthropic's repository anthropics/cwc-long-running-agents, and a Claude Code session is about to work on an item called `feature-1`. `PROGRESS.md`, the handoff note passed between sessions, has already been read. Following the file's instructions produces this sequence.

First comes a check on what was inherited:

```bash
git log --oneline -10
npm test
```

The first command shows what was just committed. The second stands in for the project's smoke test; the instructions allow the smoke test, `npm run build` or `npm test`, run once. This check exists to confirm a working tree and rule out a broken handoff.

Next, the feature is built, and its test has to qualify as passing under the "Proof before passing" rule. Claude runs it against the live app and captures a Playwright screenshot (an equivalent is acceptable). Claude then opens that screenshot, or the console log, with the Read tool. Finally, Claude confirms that the output shows what it should. If any of the three steps is skipped, the test for `feature-1` does not count as passing.

With the item complete, Claude returns to `PROGRESS.md` and makes three updates. It checks off `feature-1` as done, adds whatever it learned while building it, and notes what is next, for instance `feature-2`. The instructions call for this after each completed item because future sessions read the file cold.

The next session repeats the opening: it reads the updated note, looks at the last ten commits with `git log --oneline -10`, and runs the smoke test once.